**already_registered at attach time, after activation passed**

*I thought `already_registered` was only an activation problem. My S3 bucket activated, but attaching it to a workspace failed that check.*

The Admin API attach request for External Storage (Enterprise Frontier Safeguards, in beta) can fail it as well. The response depends on what failed:

- **`safeguards_storage`:** use the activation fix. If another organization has used the AWS account, confirm you deployed Anthropic's setup file for this bucket and activate again. If that fails or doesn't apply, register a new bucket name with its own key and roles.
- **`transcripts_storage`:** contact your Anthropic account team.

When your IAM roles have fixed names, such as `anthropic-efs-ingest`, the failure at attach may also indicate that another organization has used the AWS account.